**Leaving deleted users out of a token ranking**

By default, the Claude Enterprise per-user token report keeps rows for users flagged `deleted: true`. They can be removed, with one side effect: pages may hold fewer rows than the requested `limit`. A short page is therefore not a signal to stop; `has_more` and `next_page` remain the way to decide whether to fetch more. The setting that removes these rows on the legacy Claude API endpoint `GET /v1/organizations/analytics/user_usage_report` is `exclude_deleted_users=true`.